Three kinds of people on an Amazon Seller Central account can get help bringing its secondary users onto the Selling Partner plugin for Claude: the account owner, an administrator and a permissions manager. The Amazon Selling Partner plugin, currently in beta on the Claude marketplace, handles those invitations with a skill named `invite-secondary-users`.